**Lindy agents: sales and productivity results**

Lindy AI agents, for which Claude Sonnet 3.5 was implemented as the default model, produced two results reported in Anthropic's case study of Lindy, an AI-powered automation platform. They reduced time-to-qualified-lead by 72% for sales teams. They also delivered 3-5x productivity gains across customers' go-to-market and support workflows, which the case study attributes to eliminating tedious tasks that previously consumed valuable time.